**Migration checklist: moving a Claude workload from the Messages API to Managed Agents**

Before you port an agent from direct Messages API calls to Managed Agents, review what happens to thinking, the reasoning that Claude does separately before it writes an answer. The two products give you different amounts of control over it.

1. **Confirm the platform.** Thinking in Managed Agents is listed as available, on all models, for the Claude API, Claude Platform on AWS and Claude Models on Google Cloud (Anthropic managed). For Amazon Bedrock, Amazon Bedrock (bedrock-runtime), Claude Models on Google Cloud (Google managed) and Microsoft Foundry, the Messages API is the only API listed for thinking.
2. **Find every place that sets `thinking`.** A Messages API request has thinking on by default and accepts a `thinking` field to change it. That field has no counterpart in a Managed Agents agent definition, so these settings don't carry over.
3. **Flag any code path that turns thinking off.** Managed Agents runs with thinking always on and chooses the thinking configuration for you. A path that relied on disabling it needs another plan.
4. **Move your tuning to effort.** Effort governs how many tokens Claude spends on a response, which lets you give up some depth for speed and lower cost without changing models. In Managed Agents, you set it on the agent's model. Lower it for routine work, and raise it when answers are shallow.
5. **Revise anything that displays reasoning.** A Managed Agents session signals thinking with an `agent.thinking` event, and that event carries no text.